Anyone with the ability to save an agent in self-hosted Claude Managed Agents can direct it to any port of an allowed Model Context Protocol (MCP) host when the allowlist names that host without a port. This matters where other services share the host. The remedy is to append the port to the host's entry in `mcp.allowed_hostnames` in the settings file, writing `mcp.example.com:443` instead of `mcp.example.com`.